**Q: I manage engineering at a regulated firm, and my hunch is that checking the agents' changes will burn more tokens than generating them. Does that match Anthropic's experience?**

It does. Anthropic's guide "How to prepare for AI-driven code modernization projects" says that in a regulated environment verification, not writing the change, is usually the larger share. The guide notes that every effort differs, and names four main drivers of token cost:

- How much of the codebase has to be read versus changed.
- How involved the certificate is, the certificate being the conditions a change must meet to count as correct.
- How much new test writing and test repair the certificate demands.
- How much reconciliation work comes from other teams merging while the run is in progress.